# Annotated program: printing Claude Fable 5.2's reasoning from Go

A small command-line tool asks Claude Fable 5.2 a scheduling puzzle and prints a summary of the model's reasoning above the answer. It calls the Claude API through the Anthropic Go SDK.

```go
client := anthropic.NewClient()

adaptive := anthropic.ThinkingConfigAdaptiveParam{Display: anthropic.ThinkingConfigAdaptiveDisplaySummarized} // (1) (2)
resp, err := client.Messages.New(context.Background(), anthropic.MessageNewParams{
    Model:     "claude-fable-5-2",
    MaxTokens: 16000,
    Thinking:  anthropic.ThinkingConfigParamUnion{OfAdaptive: &adaptive}, // (3)
    Messages: []anthropic.MessageParam{
        anthropic.NewUserMessage(anthropic.NewTextBlock("Three trains share one platform. Order them so none waits over 5 minutes: ...")),
    },
})
if err != nil {
    log.Fatal(err)
}
for _, block := range resp.Content { // (4)
    switch b := block.AsAny().(type) {
    case anthropic.ThinkingBlock:
        fmt.Println("[thinking]", b.Thinking)
    case anthropic.TextBlock:
        fmt.Println(b.Text)
    }
}
```

**(1)** Adaptive thinking lets Claude decide for itself when to reason and how much. It is the recommended mode on Fable and Mythos 5/5.1/5.2, Opus 4.6+ and Sonnet 4.6+, and the `effort` parameter can be added to balance cost against quality.

**(2)** The `Display` field is an opt-in. Fable 5/5.1/5.2, Mythos 5/5.1/5.2, Opus 4.7+ and Sonnet 5+ omit the display by default, so without this field the `[thinking]` line would carry empty text.

**(3)** The `Thinking` field of `anthropic.MessageNewParams` is where Claude's internal reasoning is enabled. No `ThinkingConfigParamOfAdaptive` helper exists, which is why the program writes the union as a struct literal and hands `OfAdaptive` the address of the `adaptive` variable.

**(4)** The response content is a list of blocks. `block.AsAny()` exposes each concrete type to the type switch: reasoning is in `b.Thinking` on an `anthropic.ThinkingBlock`, and the answer is in `b.Text` on an `anthropic.TextBlock`. One or more thinking blocks come ahead of the text block, so iterating in order prints the reasoning first.